**Briefing: The Zoom plugin's guide to Server-to-Server OAuth with webhooks**

Anthropic's knowledge-work-plugins repository on GitHub contains a partner-built Zoom plugin, a Claude plugin for planning, building and debugging Zoom integrations. Among its use-case guides is one titled "Server-to-Server OAuth With Webhooks," which the guide labels a common enterprise pattern. Server-to-Server is abbreviated S2S.

The guide says the pattern shows up constantly in high-frequency forum clusters, and it quotes three questions:

- "Can I use Server-to-Server OAuth with webhooks?"
- "How do I validate webhook requests?"
- "How do I automate meeting/user/report operations across the account?"

Three skills are assigned to the pattern, in a fixed order. First comes zoom-rest-api, which covers making server-side API calls using S2S tokens. Second is zoom-oauth, whose job is correctly minting S2S access tokens with `account_credentials`. Third is zoom-webhooks, which deals with receiving events, handling URL validation and verifying signatures.

One clarification bears directly on the first forum question. Webhooks, the event notifications that Zoom sends to a developer's endpoint, do not "use" the S2S token. Zoom pushes them to the endpoint, and they are verified through webhook secrets/signatures. The guide sums this up by calling REST API calls and webhook ingestion separate authentication planes: the S2S token serves the calls that the backend makes to Zoom, while secrets and signatures serve the events that arrive from Zoom.